Product reviews scraped for a price-tracking service are full of stray tags, some of them written on purpose. The service uses async tools on the Claude Messages API, so a slow job may be marked `status: "running"` while those reviews reach Claude through another tool.

Before third-party text goes into a `tool_result`, the application should escape its angle brackets, replacing `<` with `&lt;` and `>` with `&gt;`. In Python:

```python
def escape_third_party(text: str) -> str:
    return text.replace("<", "&lt;").replace(">", "&gt;")
```

One exception applies. Text that Claude must see exactly should be left alone, such as source code that it edits. If the same service lets Claude fix its scraper's code, that file goes into the result unchanged. Escaping reduces the risk of prompt injection, where planted text tries to redirect Claude, but it doesn't eliminate the risk.